Program requirements come with the Enterprise Frontier Safeguards (EFS, beta) terms, and they can take time to meet. A company that plans to accept those terms should prepare for them while Anthropic reviews its application, which can take several weeks. During that period, the application's page in the Verification Portal shows when to expect a decision, along with anything you need to answer or try again.